**Two ways to place a widget that Claude made**

Once Claude has built a widget, an Android user can place it from either end. Starting on the home screen, the steps are a touch and hold, then "Widgets," then Claude, then the entry called Widget in the preferred size, and finally a choice from the list. Starting in the chat, the user grants "Allow" on the card if prompted, selects a size, taps "Add to home screen," and confirms. The lock screen isn't a target, and the widget runs in the default home app. Both routes belong to custom widgets in Claude for Android, in beta for Pro, Max, and Ultra plans.